**If I install the Claude Security plugin in Claude Code, I get Mythos 5.1 scans, right?**

Installing the plugin does not give you that. Anthropic makes scans powered by Claude Mythos 5.1 available in one place only, the Claude Security app on Claude.ai. The Claude Security plugin for Claude Code, which is in beta, is limited to the models that your Claude Code account already has. The plugin still scans, validates, and patches inside Claude Code. A team that wants its codebase scanned with Claude Mythos 5.1 has to use the app on Claude.ai.